**Do health probes need to be on the gateway's CIDR allow list?**

*I'm about to lock our Claude apps gateway down with `access_control.allow_cidrs`. I assumed I'd need to add the addresses our Kubernetes probes come from, or the pods will start failing checks. Right?*

No, that step isn't needed. The two health endpoints, `GET /healthz` for liveness and `GET /readyz` for readiness, are both exempt from `access_control.allow_cidrs`. A probe reaches them even when its source address falls outside the ranges you listed.

So you can restrict the gateway's listener as tightly as you planned, and your liveness and readiness probes continue to work without extra entries in the allow list.